**We run Claude Code with persistent retry turned on. My understanding is that it no longer hangs around when the organization has hit its spend limit or has no credits left. Correct?**

Correct, from version 2.1.239 onward. Persistent retry mode is the mode controlled by `CLAUDE_CODE_RETRY_WATCHDOG`. Before that release, two kinds of error left it waiting indefinitely for a reset: organization spend-limit errors and out-of-credits errors. Claude Code 2.1.239 changed the mode to fail immediately on both, so the run surfaces the problem at once. The change names only those two error types.